Jonas, a backend developer at an insurance software vendor, has a prototype agent held together with scripts. It works in demos, but his team now wants something fit for production, and Jonas wants to remain the one who decides what the agent can use and what counts as done.

Claude Managed Agents fits that goal. It is a suite of APIs for building production-ready agents, and the developer defines three things: the tools, the environments and the success criteria. Jonas would therefore specify which tools the agent has, the environments for its work, and the criteria that mark a success. Claude Academy introduces the product in "What is Claude Managed Agents?", listed under "Build your own multiplayer agent" in its collection on human-agent teams.